**Why an RTMS app drops at random and connects twice**

Random disconnections together with duplicate connections can come from a webhook handler that is slow to answer. Zoom retries a webhook when the handler's response takes too long, and the retry results in another connection to the same stream. Because a stream may have just 1 connection, the newcomer displaces the original. The partner-built Zoom Plugin for Claude describes this chain in its Zoom RTMS troubleshooting guide, under the heading Webhook Response Timing.